**Which Claude model IDs support thinking?**

*Is thinking an Opus-only thing? I need the exact IDs for a config allowlist.*

It isn't limited to Opus. Thinking, where Claude reasons before it answers, is supported on these 20 models:

- **Fable:** `claude-fable-5-2`, `claude-fable-5-1`, `claude-fable-5`
- **Mythos:** `claude-mythos-5-2`, `claude-mythos-5-1`, `claude-mythos-5`, `claude-mythos-preview`
- **Opus:** `claude-opus-5-6`, `claude-opus-5-5`, `claude-opus-5`, `claude-opus-4-8`, `claude-opus-4-7`, `claude-opus-4-6`, `claude-opus-4-5-20251101`
- **Sonnet:** `claude-sonnet-5-6`, `claude-sonnet-5-5`, `claude-sonnet-5`, `claude-sonnet-4-6`
- **Haiku:** `claude-haiku-5-5`, `claude-haiku-4-5-20251001`

Copy the IDs exactly. Two of them end in a date suffix, `claude-opus-4-5-20251101` and `claude-haiku-4-5-20251001`, while the other eighteen do not.